**Domain limits in the Claude Tag API and how each one fails**

Domain limits in the Claude Tag API come in three parts. Each list in a domain entry's `match`, the object that selects requests, takes 1–100 items. Each path pattern takes 1–1,024 bytes. A Bundle holds up to 500 entries. All three fail with status `400`, but only the Bundle limit supplies an error code, `domain_limit_exceeded`. The list and pattern limits return no code. The API is in beta, and only Claude Enterprise organizations can use it.